**Q: Our signup worker retries jobs automatically and registers every new seat with the Claude API user profiles endpoint. Anything risky in that design?**

Two things. First, `POST /v1/user_profiles` isn't idempotent, so repeating it is not a safe way to get an existing ID back. Save the returned `uprof_` ID on your customer record right after creation, and have the worker skip creation when an ID is already stored.

Second, seats are the wrong unit. When your customer is a company, it gets a single profile, not one for each person there. Register the company once in the Python SDK:

```python
profile = client.user_profiles.create(
    name="Example Corp",
    external_user_details={"reference_id": "cust-123"},
)
# store profile.id on the company's customer record
```

Every seat's requests then carry that same ID.